Subscription length decides whether a Max plan, Ultra plan, or eligible premium seat gets one, two, or three Fable limit resets (restorations of spent Fable usage) for the Claude Fable 5.2 launch on November 9, 2026. It is measured at launch, counting from the first paid bill. Canceling and coming back, pausing, or switching plans doesn't restart the clock. For premium seats on Team and legacy seat-based Enterprise plans, the count starts at the organization's first paid bill, so every premium seat in one organization receives the same number of resets.